**Q: I'm new to this. Our workflow needs Claude to run npm and git commands. Where do I tell the action those are OK?**

Pass the `--allowedTools` flag through the `claude_args` input of Claude Code Action (`anthropics/claude-code-action`). That flag is how individual Bash commands are allowed. For npm and git, the value is `"Bash(npm:*),Bash(git:*)"`, which allows those commands without asking:

```yaml
claude_args: |
  --allowedTools "Bash(npm:*),Bash(git:*)"  # Allows npm and git commands without asking
```

Commands outside your allow rules are handled by the permission mode. In auto mode, the default, a safety review decides them and can block them. With `--permission-mode acceptEdits` or `default`, most are denied.